**Engineering plugin for Claude Cowork**

The Engineering plugin is a plugin for Claude Cowork that streamlines engineering workflows. The workflows it covers are standups, code review, architecture decisions, incident response and technical documentation. It works with the tools a team already uses, and it also works standalone. Where an admin manages plugins, the Engineering plugin may not be available to a user yet.